A freelance photographer tries a business snapshot from Claude and finds it useful. She dislikes software that keeps prompting her to turn on recurring reports, and she wonders whether every future snapshot will end with the same question.

The business-pulse skill in Anthropic's Small Business plugin limits this with a short instruction to Claude: "Offer a cadence once, after a pulse the owner found useful. Don't ask twice." A pulse is the skill's report, and a cadence is a schedule for receiving it. The skill's scheduled presets are a forward-looking Monday pulse and a Friday recap.

The instruction has two parts. The offer comes after a pulse the owner found useful, and it is made only one time. Under this rule the photographer hears the scheduling offer once, and if she declines, Claude does not raise it again.